During a code review, two engineers at a car dealership group disagree about a prompt for Claude. Wen has labeled the inserted block of monthly transactions with the single word "data" because it is short. Olu thinks the label should say what the block actually holds.

Both labels are allowed. The labels are XML tags, delimiters that mark off a piece of content in a prompt, and their names are the author's choice: `data`, `records` and `sales_records` are all usable. Olu's instinct is the better guide, though, because more specific tag names generally work better than generic ones. They change the generic version:

```
<data>
{sales_records}
</data>
```

to the specific one:

```
<sales_records>
{sales_records}
</sales_records>
```